Setting a custom tool's policy to `auto` in Claude Managed Agents does not free the client from answering approvals, since `auto` can still return `ask`. Your event loop has to allow or deny that call with a `user.tool_confirmation`. Whichever confirmation lands first is acted on, no matter its sender, which means an agent able to use your API credentials could confirm a call itself. Store those credentials where the agent can't get them. The component that behaves this way is the SDK session tool runner (Python, TypeScript, Go), which executes the tools.